An organization linked to an unpublished Linked billing app on Claude Platform (beta) still pays Anthropic for each request that the app bills to it. Being linked by a test user brings no exemption, since such organizations are charged like any other customer. Actual spending is therefore part of the Linked billing testing phase.